`anthropic` on PyPI is the Anthropic Python SDK for the Claude API. It offers both sync and async clients as well as Pydantic models, and its latest version is `2.25.0`. `@anthropic-ai/sdk` on npm is the Anthropic TypeScript SDK, whose latest version is `1.25.0`. The TypeScript package supports Node.js, Deno, Bun, and browsers. Both are general-purpose Messages API clients.